A developer who needs to integrate a particular service with a Claude application can build the wrapper for that service personally. Whatever the service is, access to it can be wrapped in a server that holds the tools, and the developer's application server then connects to it as a client. Under the Model Context Protocol (MCP), this amounts to creating one's own MCP Server, which anyone may do.